**Does an upload path need a prefix?**

A developer at a furniture retailer wants to upload a product catalog to Claude Platform from a build script. He has learned that Anthropic's `ant` CLI loads local files when a string starts with `@`, and he wonders whether the upload command needs that symbol too.

It does not. The `@file` reference exists for stdin bodies and structured flag values, where `ant` replaces a string beginning with `@` with the named file's contents. Some flags natively take a file path, and those accept a bare path without `@`. The `--file` flag on `ant files upload` is one of them:

```sh
ant files upload --file ./catalog.pdf
```

In his script, a `data: "@./catalog.pdf"` value inside a `--message` document block still needs the `@`, while the `--file` argument is the plain path.